**Q: Approval happens on `auth.claude.com`, so I compare the callback's `iss` to that host, right?**

No. For Linked billing, a Claude Platform OAuth beta, the expected `iss` is `https://identity.anthropic.com/users`, and that value shows the callback came from Claude. The other check is `state`: a match with the value you stored shows that the same browser came back. A missing or mismatched value in either one means you stop. After both pass, look for `error`, because a callback carrying it in place of a code created no connection.

In Python, with `params` holding the callback's parameters and `state` your stored value:

```python
if not secrets.compare_digest(params.get("state", "").encode(), state.encode()):
    raise ValueError("state does not match")
if params.get("iss") != "https://identity.anthropic.com/users":
    raise ValueError("iss does not match")
if "error" in params:
    raise PermissionError(params["error"])
```